Claude is already off in a channel, yet Terraform still can't remove it from Claude Tag. The channel may carry a setting that blocks removal through the API. The way forward is claude.ai, where an organization owner can remove the channel; on your side, stop managing it in Terraform. You can recognize this case by the response, which is a `400` error that has no error code. Claude Tag's API is in beta and reserved for Claude Enterprise organizations.